Several customers who received suspect parts each get their own containment and their own notification, with no merging allowed. Several defects on a single part go the other way: they share one nonconformance report (NCR), listed as multiple findings, unless the customer's template requires something different. These two rules come from the edge cases of `ncr-writeup`, the NCR-writing skill in the Claude for Manufacturing plugin.